A pilot group at an interior-design studio has moved to Claude's new projects experience, and the developer who maintains the studio's transcript index must choose where to fetch their sessions. His instinct is to find out where each one executes and decide from that.

The location doesn't need checking. The Compliance API treats sessions in the new projects experience as remote sessions wherever they run, so their transcripts come from the remote session endpoints. Those same endpoints serve Cowork sessions started on claude.ai web or mobile and Claude Tag sessions started in Slack.

The index can send every new-projects session to the remote endpoints with one fixed rule. The calls need a Compliance Access Key with the relevant scope, return Claude Enterprise data only, and are subject to a second request budget beyond the shared 600 requests per minute.